**Five minutes to fix the workspace and resend**

The one-time code that your back end exchanges for a connection in the Linked billing beta has a window of 5 minutes. If the first attempt was turned away because the app lacked a default workspace, the code is still unused, so you can choose the workspace and send that same code a second time before the window closes. The error that marks this missing-workspace refusal is `unauthorized_client`.